# Questions and Answers on Managing Claude's Memory

**Where does a user go to see what Claude remembers?**

The place is Settings > Your Claude. Memory, the feature through which Anthropic's Claude keeps what it remembers between conversations, can be reviewed there.

**Can a user change what is stored, or stop using the feature?**

Both are possible. Besides reviewing memory, a user can edit it or turn it off, and all three actions are found in Settings > Your Claude.

**What form does the memory take?**

It consists of separate entries sorted by category. In the image that accompanies Anthropic's changelog announcement, the Settings dialog has Memory selected and the entries appear under two category names, Habits and People.

**Has memory always been organized like this?**

No. Claude previously kept one summary, and that summary was written once a day. Anthropic replaced it with the categorized entries.

**When do the entries change?**

They change as the conversation happens. Claude reads the entries while the user talks and updates them in the same period, instead of producing a summary on a daily cycle.

**How soon can something a user says show up in another conversation?**

According to Anthropic, it can carry into the user's next conversation right away. This follows from the timing of updates: because Claude revises the entries during the talk, the next conversation does not depend on a once-a-day summary being written first.